**The proxy looks healthy, but tool calls don't arrive**

A museum's web team updates the config of its Claude Enterprise MCP tunnel on Docker Compose, which gives curators access to a collections server from Claude. The proxy log shows `mcp-proxy listening`, so the developer calls the job done. Curators then say their requests aren't getting through.

He skipped the second check, which covers the tunnel client container. It runs from the install's deployment directory:

```bash
docker compose logs tunnel-client
```

Two things must be true of the output: it shows `relay authenticated`, and it contains no `at capacity` line. If the first line is absent or the second is present, he looks up the cause in the "Tunnel client errors" troubleshooting guidance. After both log checks pass, a tool call tests the tunnel.